**`role: "system"` messages for operator values in a Claude API tool loop**

A `role: "system"` message can carry an updated value that comes from the developer, also called the operator, during a tool loop. It is an alternative to putting that value in the user message, on models that accept mid-conversation system messages:

```json
{
  "role": "system",
  "content": "Plan mode is off. You can edit files."
}
```

A user's own words are a different case. After tool results, Claude Sonnet 5.5 and Claude Haiku 5.5 can treat a user's words in a system message as a prompt injection and ignore them.